Hiro's laptop sends its web traffic through a proxy service his company rents on the public internet. When he runs `/login` in Claude Code to reach the company's internal sign-in server, it refuses:

```
Gateway login would go through proxy <proxy>, which is not on a private network
```

The server is a Claude apps gateway. The error appears when an `HTTPS_PROXY` or `HTTP_PROXY` variable applies to the gateway host and the proxy's hostname resolves to a public address. Proxies aren't refused outright here: one whose host resolves only to private addresses is allowed and doesn't trigger this error.

Hiro has two ways forward. He can add the gateway host to `NO_PROXY` on his machine so that the connection is direct, copying the exact entry the message names. Or he can switch to a proxy whose hostname resolves to private addresses.